**Finding the data-flow boundary for `/v1/tunnels`**

Subprocessor details and the data-flow boundary for `/v1/tunnels` on the Claude API appear under "Security model" in the documentation page for that endpoint's feature, MCP tunnels, which is a research preview. Standard-policy retention is what applies instead when a `/v1/messages` request carries `mcp_servers`, the field for the MCP connector. Both features are marked "No" for HIPAA readiness and "No" for zero data retention, under Legacy ZDR and under Enterprise Frontier Safeguards ZDR (beta).